The code execution tool in the Claude API lets Claude run code inside a secure, sandboxed container. It is a server-side tool, a category that runs on Anthropic's infrastructure. That separates it from user-defined tools, which your own application executes. With code execution, nothing runs client-side: you include the tool definition in the request, and Claude handles the rest.